An identity administrator at a retail chain is preparing the app registration that will let store managers use the Claude Office add-in with Foundry under their own accounts. He previously published his own API on an app for a gateway project and asks whether he must do the same here.

He does not. For keyless Foundry sign-in, set up with `gateway_auth_source=entra` in the manifest from the `claude-for-msft-365-install` plugin, the Entra app needs the Azure Cognitive Services `user_impersonation` delegated permission. A delegated permission is one the app uses on behalf of the signed-in user. A self-exposed API is the wrong tool because the scope in this setup, `https://cognitiveservices.azure.com/.default`, targets Azure's Cognitive Services resource rather than an API the organization exposes. He gives the app that permission and passes its GUID as `graph_client_id`.